# Enforced limits and instructed limits in the clinical-trial-forecast skill

The clinical-trial-forecast skill, in Anthropic's anthropics/life-sciences GitHub repository, estimates the probability that a registered clinical trial meets its goal. It runs in Claude Science, where sub-agents (helper agents that each handle one step) write and run code on the user's computer. Its README distinguishes limits that constrain that code from limits that are only instructions to the agents.

| Limit | Kind | The README's advice |
|---|---|---|
| The Claude Science sandbox, where the agents' code runs | Limits what the code can do | None beyond the folder advice |
| The folders the user grants | Limits what the code can do | Grant the run folder only |
| `Data access allowed: files only` in the run request | Instruction only | Turn off research connectors in Settings > Connectors |
| Keeping the question and background away from steps that search the web | Instruction only | Leave BACKGROUND as none if it is sensitive |

The run folder is the directory that holds `uploads/` and `outputs/` for one trial. BACKGROUND is the optional, confidential field at the end of the run request. Of the two instruction-only rules, the README says, "Nothing enforces either," and it offers the connector and BACKGROUND steps as the way to be sure.

A separate warning concerns the inputs. Text inside the user's files can steer the agents, so the README tells users to rely on sources they trust and to check claims against their sources. One file has a defined effect under that same warning: a `project.json` at the top of `uploads/` replaces the run's setup step.